The chief executive of a software startup tells his head of people, Mateo, that the company wants to hire in a country where it has never had staff. Mateo has no plan yet and is unsure what to ask finance, legal or anyone else.

In the Employment Legal plugin from the Claude marketplace, the expansion-kickoff skill starts international expansion planning for a new country. It gathers intake, the basic facts about the planned move. It runs EOR vs. entity framing, which sets out the choice between using an employer of record and establishing the company's own entity. It drafts cross-functional questions for the other teams involved, and it surfaces flags specific to the country. Mateo runs expansion-kickoff at the beginning, supplies the intake details, and takes the drafted questions to the other departments.